# How Claude sees the terminal and editor tabs in the Claude Code VS Code extension

From version 2.1.339 of the Claude Code VS Code extension, Claude in the chat panel can look up what you ran in VS Code's integrated terminal and which files you have open. A question such as "why did my build fail?" therefore needs no pasted log.

Two tools supply the information. `mcp__claude-vscode__getTerminalCommands` returns recent commands with their exit codes and the end of their output. It covers commands started in a workspace folder, in terminals that are still open. `mcp__claude-vscode__getOpenEditors` returns the paths of workspace files in your editor tabs, the line numbers in view, and which files have unsaved changes.

The permission mode, which is the setting that controls when Claude asks for approval, decides whether a prompt comes before these lookups, unless you add a permission rule:

- In **Manual** or **Accept edits** mode, Claude asks by default. The prompt titled **Allow reading this terminal text?** displays the text that Claude would receive.
- In **Auto**, **Plan**, or **Bypass permissions** mode, Claude might not ask. If you have a `Read` deny rule, it does ask before reading the terminal.

Terminal output can contain secrets, or the contents of files that you keep from Claude. The extension masks likely secrets in the output that Claude looks up, but it can miss some. `Read` rules, hooks on the `Read` tool, and the sandbox do not filter terminal text, so anyone who depends on them to hide files should add an `ask` rule for the terminal tool.